The finance lead at a warehouse-robotics firm has a forecast for a maintenance-log agent, built from Anthropic's published $0.08 USD per session-hour. Engineering then says that the Claude Managed Agents sessions will run on Amazon Bedrock, and asks whether another partner's cloud would work as a fallback.

Both points change the plan. Claude Managed Agents is not available on partner-operated cloud platforms, with Amazon Bedrock as the one exception, so another partner-operated platform cannot be the fallback. On Amazon Bedrock, AWS bills the sessions, and Anthropic's published Claude Managed Agents rates don't apply. The forecast has to be rebuilt on what AWS charges.

Claude Platform on AWS is billed differently from Amazon Bedrock: there, session token and runtime charges convert to Claude Consumption Units at the standard rate.